The Check server's entry in the Claude marketplace names several tools that concern payrolls and payments:

```
approve_payroll
approve_external_payroll
bulk_update_payroll_items
bulk_delete_payroll_items
cancel_payment
```

Two of the names concern approval, two concern bulk changes to payroll items, and one concerns cancelling a payment. They are a few of the more than 270 tools with which the server connects Claude to the Check Payroll API.